Follow a request through Claude Managed Agents hosted on your own infrastructure. Your application sends it to a server in your network through the SDK or the `ant` CLI, and the server keeps its data in a database there. When the agent needs the model, the server calls your configured inference provider, which is the Claude API unless you set another. Workers in the network pick up tool work by polling the server. The server or servers, their database, and your sandboxes together form a deployment of self-hosted Managed Agents.